Tomás writes a command-line research helper that launches whatever local Model Context Protocol (MCP) server a user configures and talks to it over stdio. His client is modern-only: it uses revision `2026-07-28`, with version and capabilities sent as per-request `_meta`. Bug reports about older servers are hard to read, because the first real request sometimes errors, sometimes hangs and sometimes seems to go through.

Those servers are legacy (revision `2025-11-25` or earlier, built on the `initialize` handshake), and a modern-only client cannot work with them. The MCP specification says that on stdio the client SHOULD send `server/discover` first, so that the pairing fails deterministically. The client then surfaces an actionable error to the user. The probe does not make the legacy server usable; it gives Tomás one predictable point at which to tell the user that the server's protocol era is incompatible.